**I resumed an old Claude Code conversation with different `--append-system-prompt` text, and it seems to be ignored. Bug?**

That is the default behavior. A resumed conversation holds on to the system prompt it began with, so its history stays behind the same prompt. This applies both when you pass different `--append-system-prompt` text on the resume and when you've upgraded Claude Code in between. The new prompt comes into effect after the conversation is compacted, for example with `/compact`, or when you start a new conversation. Certain cases involving system prompt flags are exceptions, where Claude Code rebuilds the prompt on every request instead.